# Choosing a browser tool in the Claude beta Messages API

Several tools in the `browser` toolset of Claude's beta Messages API answer distinct needs. This guide matches each need to a tool and its input type.

**The goal is to load an address or move through history.** Use `navigate` with `BetaBrowserNavigateInput`. It goes to a URL, and it also handles back, forward and reload. A URL may leave off its protocol, in which case `https://` is the default.

**The goal is an additional tab.** Use `new_tab` with `BetaBrowserNewTabInput`. The tab it opens is empty, and the tool returns the new tab's tab_id.

**The pointer must reach a spot with no click.** Use `mouse_move` with `BetaBrowserMouseMoveInput`. It takes the pointer to a viewport coordinate, meaning a point in the browser viewport measured in pixels, and clicks nothing.

**A middle-click is required.** Use `middle_click` with `BetaBrowserMiddleClickInput`. The click can land at a viewport coordinate or on an element identified by reference.

**The question is what a tab logged.** Use `read_console` with `BetaBrowserReadConsoleInput`. Its output lists console log entries, errors and warnings, each on one line, gathered since the driver attached to the tab and since the previous read. Treat an empty result with care when the tab predates the attach, because emptiness in that case does not mean there was no traffic.